**Unmatched pinned model IDs in Claude Code**

An unmatched pinned ID is a value in an `ANTHROPIC_DEFAULT_*_MODEL` variable that Claude Code can't tie to any model. For such an ID, Claude Code defaults to a 1M context window. The model behind the ID may accept less than that, and in that case the real window needs to be set. Releases before v2.1.323 behaved differently: they assumed 200K by default, so on those versions the `[1m]` suffix is appended to the ID when the model accepts 1M.